For a festival on-sale day, an event ticketing company is writing a load test. The developer needs a worst-case number: how much can be running at the same moment on one self-hosted Claude Managed Agents server? Her draft says 128.

The draft counts only half. With `scheduler.max_concurrent_turns` at its default, a server has 128 ordinary turns and, on top of those, up to 128 agents from dynamic workflows. The peak for one server is therefore 256: 128 workflow agents plus 128 other turns.

Dynamic workflows are a beta feature, on by default, in which an agent writes a script that starts many agents and combines their results. An agent whose multiagent type is `multiagent_20261001` has them unless its definition turns them off, and it can start a run without being asked. If the company has such agents, the test should plan for both groups.